**Q: Our researchers used to maintain their own network allowlists in the Claude Science desktop app, and now they say the organization controls it. Can I see when that switched?**

Yes. Query the Compliance API activity feed (`GET /v1/compliance/activities`) and look through the `updates` array of `ClaudeOrganizationSettingsUpdated` activities for the type `claude_science_managed_network_allowlist_enabled`. That entry records a change to the setting that places the network allowlist of the standalone Claude Science desktop app under the organization's management, rather than leaving each member to manage their own.

```json
{
  "type": "claude_science_managed_network_allowlist_enabled",
  "previous_value": false,
  "current_value": true
}
```

The `previous_value` and `current_value` fields are each boolean or null. This entry covers who manages the allowlist. Edits to the hostnames on the organization's list are recorded under a different type, `claude_science_network_allowlist_changed`.